Model Context Protocol (MCP) relocates two jobs in an application built on Claude: defining tools and executing them. Both move off the developer's own server and onto MCP servers, which are dedicated, specialized servers built around an outside service. In a GitHub integration, for instance, an MCP Server for GitHub holds and runs the GitHub tools, so the developer does not author them.